**Q: I called the Claude Tag endpoint for listing Slack channels and got far fewer channels than our workspace has. Is something broken?**

Probably not. In Anthropic's beta Organization API, List Slack Channels returns only the channels of one Slack workspace that have been set up for Claude Tag, ordered newest first by `created_at`:

```
GET /v1/organizations/claude_tag/slack_channels
```

A channel becomes set up in claude.ai, through Claude's first use in it, or through a Set Up Slack Channel request. Any channel that has not been set up is absent from the response, because Slack itself holds the full list of a workspace's channels. One more case can surprise you: if your organization owns a workspace only through a Slack Enterprise Grid, the request returns 404 until that workspace is set up.